# Editor's markup on a draft wiki article

The draft describes Claude Managed Agents sessions with async tools (beta, header `managed-agents-2026-04-01`), in which the agent starts scripts that make tool calls. Four sentences need rewriting before publication.

**Draft:** "After starting scripts, the agent pauses until they finish."

**Revision:** After a response that only starts scripts, or one that uses no tool, the agent waits until a script gives output, a script ends, or a message arrives. A call that becomes an MCP Task can also end the wait. If a script fails to start or the script-starting response is cut off, the agent carries on immediately.

**Draft:** "Async tools raise the limits, and each message resets them."

**Revision:** One value changes: the time limit for a call that becomes an MCP Task. Limits on a script's output and its calls' results are totaled over the script's entire life. Limits on a turn continue counting through every message in that turn.

**Draft:** "Seeing `running` after `requires_action` confirms that all waiting calls have answers."

**Revision:** The thread returns to `running` when you answer the last call waiting on you, but it can do so earlier. An answer that leaves other calls waiting can cause the change, and so can an accepted message, a message from inside the session, or an update that removes a waiting call's tool. The thread may go idle again with no response from the agent.

**Draft:** "A background server keeps the thread running, and an interrupt shuts it down."

**Revision:** In a cloud environment, a process that a call leaves in the background has no hold on the `running` status. It can outlast both the call's timeout and an interrupt. It can stop after the sandbox goes a few minutes without calls, even while a script is open.